# Setting lookup: five names that control access in self-hosted Claude Managed Agents

Use this list to find the setting for an access change on a Claude Managed Agents server that you host yourself.

**`server.addr`** sets where the server accepts API requests. Its default behavior is to listen on `127.0.0.1:8400`, which no other machine can reach. Set it to change the address, the port, or both.

**`CMA_PUBLISH_ADDRESS`** belongs in the `.env` file of the Docker Compose stack. The stack publishes port 8400 on the host's loopback address, `127.0.0.1`, and this variable moves it to a different address. If you stay on loopback, check the Docker Engine version. Release 28.3.3 or later is needed, because under some older releases a port published on loopback is reachable from the host's local network.

**`audiences`** is part of single sign-on. When several deployments exist, each should list entries that appear in no other deployment. A deployment configured that way rejects tokens meant for the others.

**`default_role`** is also a single sign-on setting. Leave it unset in a deployment that serves one trust level, and assign roles only to the callers who are allowed at that level.

**`inference.headers`** matters when deployments send model calls through a model gateway. Put a header such as `x-tenant-id` there, with a different value in each deployment, so that the gateway can distinguish them.

One related separation is a rule about storage. Deployments that use a secret manager need their secrets kept apart in it, within the secret manager limits that apply to the server.